**Zoom Meeting SDK in Unreal: where do in-meeting events get handled, and what's the last step?**

In-meeting events go through the wrapper's event interfaces. That is the guidance in the Unreal lifecycle workflow document of the Zoom plugin for Claude, a partner-built plugin in Anthropic's knowledge-work-plugins GitHub repository. The wrapper is the Unreal layer around the SDK that gets initialized at project startup, and event handling is the fourth of five steps, coming after the join/start flow.

The fifth and final step is cleanup, in which the integration releases the session and its resources.